Renata wants a record of each request that goes into her Claude Code sessions, so that she can later see which phrasings worked well. She has been pasting prompts into a notes file by hand and misses half of them.

A hook on the `UserPromptSubmit` event automates this. Hooks are user-defined handlers that Claude Code executes at set points in its lifecycle, and `UserPromptSubmit` fires when a prompt is submitted, before Claude processes it. With a command hook, her script gets JSON context about the event on stdin and can append it to her notes.

She should not assume that every entry is something she typed. `UserPromptSubmit` also fires on turns that Claude Code starts on its own, so the file can contain more entries than the prompts she remembers writing.